**Startup order in a Kubernetes upgrade of self-hosted Claude Managed Agents**

A self-hosted Claude Managed Agents deployment on Kubernetes uses two Helm charts. The server chart runs the server, and the sandbox chart runs the dispatcher, the component that manages sandboxes. An upgrade applies them in a fixed order, server first.

A new release begins by migrating the database, meaning it changes the schema, and only then starts the server. A long-running query or a long-running transaction can block that migration, so the operator looks at `pg_stat_activity` in the database before running Helm. With neither present, the server chart is upgraded from the top directory of the new release archive:

```bash
helm upgrade cma-server kubernetes/server/chart --namespace cma-server -f cma-server-values.yaml --wait
```

A database larger than a few gigabytes calls for `--timeout 30m` on this command, which keeps Helm waiting while the migration runs.

The sandbox chart follows once the server command has succeeded. Upgrading it brings the dispatcher back, which was scaled to zero at the start of the maintenance window:

```bash
helm upgrade cma kubernetes/chart --namespace cma -f cma-values.yaml --wait
```

This second command is repeated per environment. Each run substitutes that environment's Helm release name, namespace and sandbox values file for `cma`, `cma` and `cma-values.yaml`. One kind of cluster is an exception: GKE 1.36.3-gke.1767000 or later with sandboxes on the `v1alpha1` API has its own steps for the GKE version, which replace the command. Every other cluster uses it as shown.